**Q: How should the commerce-agents merchant agent answer "is this run ahead of the last one?", and what if there was no last one?**

Anthropic's `performance-insights` skill in anthropics/commerce-agents calls this pace against a comparable, which is the last run of the same thing or peers at the same point in the cycle. The agent is told to fetch the comparable as its own `query_metrics` series, name it, say why it is comparable, and state the gap at the same point in the cycle instead of the two totals.

When the data holds no comparable, as with a first run or first season, the skill says to state that, give the pace on its own terms, and offer the nearest substitute the data holds, labeled as a substitute.